A plant whose experience with a part is at 500 units has only an extrapolation to offer when asked for a price at 50,000, and that number should not pass as a quote. Any requested quantity far beyond what the plant has run gets an explicit flag saying so, on the view that the disclosure protects everyone involved. Claude is directed to raise that flag by the quote-build skill in the Claude for Manufacturing plugin.